**Is there a separate "disable" procedure for Anthropic's Compliance API?**

*A colleague enabled the Compliance API before I joined. I assumed that undoing it means deleting our keys or filing a request. Is that right?*

Normally you need neither. The control is the **Compliance API** toggle, the same one your colleague switched on during setup, and you turn it off there. The exception is a Claude Console organization with Enterprise Frontier Safeguards, which can't turn the API off itself.

Consider the cost before you flip the toggle. Any activity and transcripts that go uncaptured during the off period are lost for good, and switching the Compliance API on again later doesn't recover them.